Aisha reviews security designs at a logistics startup. A colleague proposes running agents with the Vercel self-hosted sandbox demo from Anthropic's claude-quickstarts repository, and her first question is what an agent could find if it started poking around its own machine.

The agent in a Vercel Sandbox runs arbitrary bash, so it can read whatever the Sandbox holds. The demo is built around that. The environment key, the credential used to poll the self-hosted environment's work queue, stays in the Vercel Function. The Sandbox receives the work item's per-session `secret` and nothing else. Inside that secret is a sessions token scoped to one session, so a leaked token cannot claim another session's work. The runner, `runner/runner.mjs`, decodes the token from `ANTHROPIC_WORK_SECRET` and builds its client with it. Its log output begins with `credential=per-session token`, which Aisha can check.